**Collecting several messages before one thread request**

A support bot might gather input in pieces and want none of it to reach the Claude API until it is ready to ask for a reply. On the SDK's message thread helper (message threads are in beta), adding a message and sending a turn are separate actions. The method that only adds is `thread.append(...)`. C# and Go capitalize it as `thread.Append(...)`, and PHP writes `$thread->append(...)`.